**Q: Fifty channels, one workspace. Surely "How Claude participates" inherits from the workspace in Claude Tag, so I can write it once?**

No, a workspace has nowhere to keep it. "How Claude participates" is the claude.ai name for `reply_mode`, and in the Claude Tag API (beta, Claude Enterprise organizations only) only a Slack channel stores that setting. A workspace's JSON always shows `null` for `reply_mode`.

If you send a workspace any value other than `null`, such as `{"type": "mention_only"}`, the response is `400`. Sending `null` to a workspace changes nothing. To put all fifty channels on one mode, call Update Slack Channel for each of them, and expect `400` from any channel that can't store a reply mode or doesn't have the mode available.